**How does a `GetNextPage()` loop know when to stop?**

*I've used plenty of Go clients with a "has more" check. What's the pattern for paging through message batches by hand in the Anthropic Go SDK?*

The loop condition is simply `page != nil`. Fetch the first page with `.List()`, range over its `Data` field, then overwrite both `page` and `err` with the result of `GetNextPage()`:

```go
page, err := client.Messages.Batches.List(context.TODO(), anthropic.MessageBatchListParams{
	Limit: anthropic.Int(20),
})
for page != nil {
	for _, batch := range page.Data {
		fmt.Println(batch.ID)
	}
	page, err = page.GetNextPage()
}
if err != nil {
	panic(err.Error())
}
```

Both the first `List` call and each `GetNextPage()` call assign to the same `err` variable, and you inspect it once, after the loop has ended.